**How to wipe and reuse a Docker Compose directory after an MCP tunnel compromise**

Use these steps when a Claude Enterprise MCP tunnel has been archived, its Docker Compose stack is stopped, and you want to keep the deployment directory and its `.env`. They don't apply if the tunnel's banner said "This is a beta tunnel," which calls for a new directory.

1. **Settle the evidence question.** When your security team needs evidence, place one copy of the credentials in encrypted offline storage before you delete anything. Each other backup is on the deletion list, and so is your own certificate authority (CA) if you deployed one.

2. **Leave the daily renewal in place.** It is removed only when the directory isn't reused.

3. **Delete `data/`.** The purpose is to keep a new install from using the old CA again. Work with this install's own directory and type its full path, which protects other directories of the same name.

   ```bash
   sudo rm -r /path/to/mcp-tunnel/data
   ```

4. **Deal with backups.** Once no install uses the CA, delete any backup of these credentials. The evidence copy stays.

5. **Edit `.env`.** After the Owner creates the new tunnel and before you install, change `TUNNEL_ID` and `TUNNEL_DOMAIN` to the new tunnel's ID and domain.

6. **Recreate the data directory.** Skip the usual commands for preparing the deployment directory and run this in your directory:

   ```bash
   sudo install -d -m 0700 -o 65532 -g 65532 data
   ```

Continue with the Docker Compose setup, using new tokens and a new CA. If the host itself could be compromised, rebuild or replace it before you set up the new tunnel.